**Q: What kinds of secrets can go into a Managed Agents vault, and how does the right token reach the right MCP server?**

Vaults in Claude Managed Agents (beta) hold an end user's third-party credentials, and they support two categories:

- **MCP credentials**, with the types `mcp_oauth`, `static_bearer` and `wag`.
- **Environment variables**, with the type `environment_variable`.

For MCP credentials, the match is made by URL. Each one is keyed by an `mcp_server_url`. When the agent connects to a server at that URL during a session, the token is injected automatically. A credential keyed to `https://mcp.linear.app/mcp`, for example, supplies its token when the agent connects to the MCP server at that address.